**File transfers stopped after changing a connector's server URL**

If Claude stops uploading and downloading files right after a developer edits or adds an MCP server URL on a Connectors Directory listing, the host approval no longer fits the listing. Anthropic's approval extends just to the URLs present at the time it was granted. In the developer portal the hosts appear as **Paused**. To get them approved for the new address and resume file transfers (built on an experimental MCP extension), the developer goes to **File hosts** and clicks **Request a review**.